`ZoomMtg.inMeetingServiceListener` registers callbacks for meeting events in the Zoom Meeting SDK Web. The troubleshooting guide in the partner-built Zoom plugin (anthropics/knowledge-work-plugins) lists three causes when its callbacks never fire. The listener may have been registered too late: registration can come before or after init, but the SDK must be ready. The event name may be wrong. Or the meeting may not be fully joined, so events should be expected only after the join success callback.

```javascript
ZoomMtg.inMeetingServiceListener('onUserJoin', callback);

ZoomMtg.join({
  success: () => {
    // Now events will fire
  }
});
```